**I thought the display columns chosen during build-eval were final. Does a speed or spend goal change them?**

It does. In `/claude-api hillclimb`, the iterative loop that improves a Claude app against a fixed eval, the goal forces its own column. The loop keeps its settings in `_state.json`, where `perf_fields` lists the performance fields being tracked. A latency goal requires `latency_s` in that list, and a cost goal requires `cost_usd`. Whether you picked the field as a display column in build-eval, the earlier stage where the eval was created, makes no difference. Open `_state.json` after choosing the goal and add the matching field if it is missing.